"Dynamic workflows" is the name Claude Managed Agents gives to its mechanism for large jobs. With it, an agent runs many agents and organizes their work in phases, as a workflow run that proceeds in the background. The scale it is meant for is on the order of hundreds of documents or many sources. It is enabled through the `workflows: {type: "enabled"}` setting in the agent's `multiagent` configuration.